Two days before publication, a sector head must decide which graphics his team builds first for a new report on an industrial company. He wants to know which ones the financial pages depend on most.

Among the charts on the Financial Analysis & Performance pages, the report template in Anthropic's initiating-coverage skill (anthropics/financial-services repository) marks two as critical. Revenue by Product/Segment is a stacked area chart of revenue composition by product line or business segment over time; it shows mix shift and which products are driving growth. Its example segments are Product A, Product B, Product C and Services revenue.

Revenue by Geography is a stacked bar chart of revenue by region over time, with North America, Europe, Asia-Pacific and Rest of World as example regions. He assigns these two first, as area and bar charts respectively.